The access check for Enterprise Frontier Safeguards (EFS, in beta on Claude Platform) relies on logs that your organization owns. It shows who reaches two resources: your Amazon S3 bucket and your customer-managed key. For the bucket, the record is AWS CloudTrail; for the key, it is the key's audit log. Should either one show a caller other than the expected ones, contact your Anthropic account team.